The hooks of a Claude Code mod share the variables in the mod's file. A mod is a plugin of JavaScript or TypeScript event handlers, and "hook" here means one of those handlers, not a settings hook configured in a settings file. Because the variables are shared, whatever one hook records is available for another to show. One hook can count tool calls, for example, while a second displays the count beside the spinner.